The head of engineering at an insurer is comparing vendors for three purposes: the programs his developers write code in, a way to manage the AI agents that teams are building, and AI assistance that the company can control at scale.

Three entries under Coding tools in Anthropic's "Powered by Claude" directory, a curated list of businesses that use Claude, line up with those purposes. JetBrains develops professional developer tools and IDEs (integrated development environments), including IntelliJ IDEA and PyCharm. Qodo provides a unified platform to deploy and govern custom agents across the entire SDLC, or software development lifecycle, from initial coding to agentic code review. Tabnine builds AI infrastructure that embeds context-aware AI into the software development lifecycle; its listing says this gives organizations the control, security and governance required to run AI at scale in production.